**Linking Claude API spans to your trace without the Anthropic SDK**

*We call the Claude API over raw HTTP from TypeScript. I assumed only the Anthropic SDK could tie API spans to our OpenTelemetry traces. Are we stuck?*

You can make the link yourself, with raw HTTP or another client. Inject the active span's trace context into the headers of the outgoing request using `W3CTraceContextPropagator`:

```typescript
import { context, defaultTextMapSetter } from "@opentelemetry/api";
import { W3CTraceContextPropagator } from "@opentelemetry/core";

new W3CTraceContextPropagator().inject(context.active(), headers, defaultTextMapSetter);
```

In this line, `headers` is the object holding your request headers, and `context.active()` supplies the currently active context. Run it inside the span you want the Claude API span connected to, then send the request with those headers. The two packages involved are `@opentelemetry/core` and `@opentelemetry/api`.